**How do I drop someone from one Claude Console Workspace while keeping them in the organization?**

Watch the Workspace dropdown, because it decides what the removal applies to. Go to the Members page at platform.claude.com/settings/members and select the specific Workspace in that dropdown menu. At the end of the person's row, open "More actions" (the three dots), choose "Remove member", and click "Remove" to confirm.

If the dropdown reads "All" when you do this, the person is removed from your whole Claude Console organization rather than from one Workspace. Also note that organization members with the Admin or Billing role cannot be removed from Workspaces.